**I heard Fast Mode for Claude Opus 5.5 is still only a beta if you reach Claude through Google Cloud's Anthropic managed offering. Is that right, and what does it cost?**

That is mistaken. Anthropic's October 22, 2026 announcement states that Fast Mode on Claude Opus 5.5 is generally available for customers using Claude Models on Google Cloud (Anthropic managed). The price is $8 per million input tokens and $40 per million output tokens. Fast Mode prioritizes speed, and Anthropic says it offers up to 2.5x faster output token generation. Usage on the Anthropic managed offering is billed through a single Google Cloud invoice and draws down the customer's existing Google Cloud commitment.